With the Batch API on Claude Platform, Anthropic keeps the batches in storage whether Anthropic Human Review, its review of automated safety findings, is on or off. Workspaces using Enterprise Frontier Safeguards (EFS) are included. Although EFS lets an organization do its own review, the organization's team can't review batch requests in those workspaces.